**Q: "Autoregressive" shows up in descriptions of the model under Claude. Does the word mean it comes out of pretraining ready to take questions?**

No. An autoregressive language model, the kind that underlies Claude, is pretrained on one objective: given the earlier text of a document, predict the next word. That objective does not make the model inherently good at answering questions or following instructions. People working with a model at this stage often need deep skill in prompt engineering to draw out the behavior they want. The usefulness arrives later, through fine-tuning (further training on additional data) and RLHF (reinforcement learning from human feedback), which refine the pretrained model for a wide range of tasks.